Skill sharing is a Claude Enterprise setting that lets members pass a skill, or a plugin they made, directly to specific colleagues. A skill is a folder of instructions, scripts, and resources that Claude loads for a task, and a plugin bundles skills with components such as connectors and sub-agents. Recipients can use what was shared but can't edit it. Skill sharing is on by default, unless the organization has set a skills preference.